A schema meant to keep working on models later than Claude 5.5 should contain only keywords that belong to JSON Schema. Testing against Claude Haiku 5.5 may not expose a stray one, because that model, like Claude Mythos Preview and the other Claude 5.5 and earlier models, tolerates most foreign keywords in structured outputs. Later models respond with an error instead. Such keywords are called nonstandard keywords, and OpenAPI's `nullable` is one of them.